**Recovery from unexplained 400 errors in Claude Code**

Recovery from unexplained 400 errors was revised in Claude Code 2.1.347, released December 14, 2026, for sessions behind gateways and on Bedrock, Vertex and Foundry. Under the new approach, Claude Code retries once. After that it turns off optional API features, and they stay off until you run `/clear`.